If you are choosing tools for an agent built with the Claude API, favor general-purpose ones over tools that each do one narrow job. A tool that reads any file or runs any command can be combined by Claude for many tasks, as Claude Code shows. This guideline, the key insight for effective agents, is that tools should be reasonably abstract and not hyper-specialized.